Executing a written consent, a board approval adopted in lieu of a meeting, binds the entity and becomes a corporate record. For that reason a user whose Role is Non-lawyer gets asked, before output, "Have you reviewed this with an attorney?" The Role comes from `## Who's using this` in the file `~/.claude/plugins/config/claude-for-legal/corporate-legal/CLAUDE.md`, which Claude is instructed to read first. This check is the consequential-action gate, Step 4.5 of `/written-consent`, a skill in the corporate-legal plugin of Anthropic's claude-for-legal repository on GitHub.